Lena's team builds an invoice-matching agent and already has a set of tests for scoring it. She wants to try letting Sonnet consult Opus, and needs to know the setup steps and how to judge whether it pays off.

The feature is the advisor tool, which Anthropic made available in beta on the Claude Platform on April 9, 2026. It lets an executor model, which runs the task, ask an advisor model for guidance. Getting started takes three steps:

1. Add the beta feature header `anthropic-beta: advisor-tool-2026-03-01`.
2. Add the `advisor_20260301` tool to the Messages API request.
3. Modify the system prompt based on the use case.

For judging the result, Anthropic recommends running an existing eval suite against three configurations: Sonnet solo, Sonnet executor with Opus advisor, and Opus solo. Lena's invoice tests would be run once for each.